An orchestra's developer maintains a plugin that drafts program notes. Its check errored with an empty explanation, and she has spent the morning looking for a way to make the check run again.

The empty value is the explanation. In Claude Platform's Plugins API, a content scan that is `errored` with `reason: null` was prevented by a compliance configuration, such as customer-managed encryption keys or zero data retention. As long as that configuration is in place, no new scan can run, so there is nothing to retry.

Her way forward is to store a new version. For an organization-owned plugin in a `manual` marketplace, that means uploading one through the API. The new version is not scanned and reads:

```
content_scan: null
```

Once the configuration is gone, she should get a new scan, either by uploading the same files as another version or by retrying in claude.ai if it offers a retry.